**A 1M-token Claude Code session compacted early**

You select a model with a 1 million token window in Claude Code, such as Opus 4.6 or Sonnet 4.6, and the conversation gets replaced by a summary long before the window is full. This can happen, because the point where automatic compaction runs depends on model and configuration and is not necessarily the size of the window. The case is known as compaction near 400K on a 1M model, after the approximate token count at which it occurs.